Before recommending Claude to a colleague who uses a screen reader, team lead Noor wants to know whether he will hear when Claude finishes or when it is waiting on him.

In the chat panel of the Claude Code VS Code extension (version 2.1.236 or later, no setup needed), a screen reader announces four kinds of events:

* **Replies**: each reply once it's complete, with code blocks summarized as a line count.
* **Requests**: permission prompts, questions from Claude, and plans ready for review.
* **Status changes**: for example, Claude starting work, being ready for input, or queuing a message.
* **Errors and consent prompts**: errors in the conversation, the usage-credits consent prompt, and the flagged-request prompt.

Noor's colleague will therefore hear when an approval is pending. A reply's announcement gives the line count of a long code block in place of the code.